# Support Thread: Renaming an MCP Server Produced a Second 400 Error

*An illustrative exchange about the MCP connector on Claude Opus 5.6.*

**Developer:** Our MCP server is named `localhost:8080`. Claude Opus 5.5 took the name, but Claude Opus 5.6 gives a 400 error.

**Engineer:** The colon is the cause. Rename the server. A short name using just ASCII letters, digits, hyphens and underscores needs no change on Claude Opus 5.6, so `tickets_dev` fits. Test your other names that fall outside that pattern, since the API may reject them too.

**Developer:** Done. We also shipped other tool fixes to conversations already in progress, and some now fail with "bound to a different conversation."

**Engineer:** That is a separate check. When a thinking block comes back, the API confirms that the system prompt, tools and messages before it are unchanged. On Claude Opus 5.6, a Messages API request that fails the check gets this 400 error by default, though it might succeed on Claude Opus 5.5. Apply any fix that touches the system prompt or tools in new conversations.

**Developer:** One failing conversation had no edits from us.

**Engineer:** Look at two things. A change in an MCP server's tool list can fail the check. So can dropping an empty thinking block from the history, so keep those blocks.

**Developer:** Does the same caution cover our computer use agent on Amazon Bedrock?

**Engineer:** Yes. Claude Opus 5.6 returns a 400 error for `computer_20251124`, which Claude Opus 5.5 accepts there. Move to the `computer_toolset_20260801` toolset and update the agent loop. That changes your tools, so introduce it in new conversations.